**Briefing: publication and data sharing in the clinical-trial-protocol template**

**Subject.** Section 10.1.11, "Publication and Data Sharing Policy", of FDA-Clinical-Protocol-Template.md, an asset of the clinical-trial-protocol skill in Anthropic's anthropics/healthcare repository. The template is a suggested format for Phase 2 and 3 trials funded by the National Institutes of Health (NIH).

**What the protocol describes.** The publication and authorship policies belong here, with a reference to the Manual of Procedures (MOP) if the details are kept there. For a study with multiple investigators, the template suggests that the text might put an Executive Committee in charge of developing publication procedures and resolving authorship issues.

**What the study must comply with.**
- NIH Public Access Policy
- NIH Policy on the Dissemination of NIH-Funded Clinical Trial Information
- Food and Drug Administration Amendments Act of 2007 (FDAAA)
- Clinical Trials Registration and Results Information Submission rule
- NIH Data Sharing Policy (if applicable)
- NIH Genomic Data Sharing Policy (if applicable)
- NIH Data Sharing Policy and Implementation Guidance
- Any other relevant policies, such as those specific to an NIH Institute or Center (IC)

**What the example text says.** It describes the Public Access Policy as ensuring that the public can reach the published results of NIH-funded research: scientists must submit final peer-reviewed journal manuscripts arising from NIH funds to the digital archive PubMed Central upon acceptance for publication. The example then commits the trial to registration at ClinicalTrials.gov and to submitting its results information there, and promises that every attempt will be made to publish in peer-reviewed journals. Other researchers may request the data "x years after the completion of the primary endpoint" by contacting a person, awardee institution or data repository that the author specifies.